**Does a botched connect token switch on Docker Compose mean an outage for our Claude Enterprise MCP tunnel? I need to tell the team whether to expect downtime.**

Not immediately. The switch starts a second tunnel client next to the existing one and removes the existing one only if the newcomer authenticates. When the second client fails, the old one carries on serving.

Watch out for a restart, though. A tunnel client reads its connect token at startup, and the first step of the switch already overwrote `data/connect-token` with the new token. If the old client restarts, it picks up that new token in place of the one it has been running on. Should the cause take a while to correct, store the old token in that file again.